In its on-page SEO checklist, the content-creation skill of Anthropic's marketing plugin covers headings and images. A page has one H1, its top-level heading, which matches or closely reflects the title tag. The H2 and H3 subheadings are descriptive and include secondary keywords (the 2-3 supporting search terms chosen for the piece) where that reads naturally. Image alt text is descriptive too, and it includes a keyword where relevant.